**Q: Our meetings are always in English, yet the Zoom RTMS transcript takes a noticeable while to settle down at the start. Can I get rid of that lag?**

The delay comes from Language Identification (LID). When LID is enabled, RTMS auto-detects and auto-switches languages, which the RTMS troubleshooting guide in the partner-built Zoom Plugin for Claude gives as the cause of a noticeable startup delay before transcription stabilizes. When you want a fixed language, set it with `src_language` and disable LID:

```javascript
transcript: {
  content_type: 5,
  src_language: 9,   // English
  enable_lid: false  // Fixed language, no auto-switch
}
```

Here 9 selects English, and `enable_lid: false` stops the automatic switching.